A training company's owner likes the idea of help with prospect emails but worries that a message could go out under her name before she has read it.

In the happy-path example of the lead-triage skill from Anthropic's Small Business plugin, the follow-up email is only displayed. The example marks it "Draft shown. Not sent." This is the draft for sample lead Sarah Chen:

```
Subject: Re: API limits question

Hi Sarah,

Happy to answer the API limits question properly on a short call rather
than over email.

[Owner adds availability after booking]

Would that work?

[Owner name]
```

Two bracketed placeholders remain for the owner to complete: her name, and the availability that she adds after booking. This fits the plugin's stated behavior that every skill pauses before taking action and that nothing sends without the owner's say-so.